**Turning a plain Java string into a vault metadata value**

Tagging a new credential vault in Claude Managed Agents (beta) with `"usr_abc123"` takes two pieces from the Anthropic Java SDK. The string is wrapped first, and the key-value pair is then set on a builder nested inside the vault's request class. The wrapper type is `com.anthropic.core.JsonValue`, and the builder is `VaultCreateParams.Metadata.builder()`.

```java
VaultCreateParams.builder()
    .displayName("Alice")
    .metadata(VaultCreateParams.Metadata.builder()
        .putAdditionalProperty("external_user_id", JsonValue.from("usr_abc123"))
        .build())
    .build();
```